Deep prompt engineering skill is often the price of getting the wanted behavior from a language model that has not yet been refined. Such a model is not inherently good at carrying out instructions or giving answers to questions. Fine-tuning (further training on additional data) and reinforcement learning from human feedback (RLHF) close the gap and make it more useful for many tasks. The unrefined starting point is a model that has been through pretraining only, the initial training on unlabeled text.